**Self-hosted sandbox: what stops working**

A self-hosted sandbox runs the tools and code of a Claude Managed Agents (beta) agent on your infrastructure, through a worker program that you operate. Switching to one from a cloud environment turns off four cloud features:

- `file` and `github_repository` session resources
- repository skill discovery
- environment variable credentials in vaults
- the cloud sandbox's preinstalled runtimes and packages

You then stage input files and mount your GitHub repository yourself, and the sandbox has whatever your worker provides.